**Fixing a channel's notes without being an Owner**

A teammate who spots a wrong entry in what Claude remembers about a Slack channel doesn't need a special role to fix it. Being in the channel is enough to add an entry, see what is stored, or have it corrected, all through messages to Claude there. Working with the underlying memory files of a workspace and its channels, whether to view, edit or delete them, is something an Owner in the Claude organization can do. These are the two ways of managing Claude Tag memory.